**Exact file paths for `ant` completions in bash and fish? Putting them in a provisioning script.**

`ant`, Anthropic's command-line tool for the Claude API, generates each script with `ant @completion` followed by the shell's name, and you redirect the output to the right place.

The bash script goes to `/etc/bash_completion.d/ant`:

```bash
ant @completion bash > /etc/bash_completion.d/ant
```

The fish script goes to `~/.config/fish/completions/ant.fish`, under the user's home directory:

```bash
ant @completion fish > ~/.config/fish/completions/ant.fish
```

Watch the file names: the bash file is plain `ant` with no extension, whereas the fish file ends in `.fish`. Should the provisioning script cover more shells later, `ant` also ships completion for zsh and PowerShell.